When a model writes a file or generates a plot partway through an eval run, the hillclimb report can show that artifact directly beneath the text of the turn where it appeared. The same placement works for an artifact that the turn consumed. An adapter gets this by listing the artifact on the transcript entry itself:

```json
{
  "role": "tool_result",
  "content": "wrote summary.json",
  "attachments": [{ "kind": "json", "ref": "outputs/summary.json" }]
}
```

The hillclimb state schema (v2) names this field `Turn.attachments`.